**Memo to finance: why our Claude API token lines moved in June 2026**

You asked which platform changes touch the forecast. There were four.

**Token counts per document rose with the new models.** Claude Fable 5 and Claude Mythos 5, launched June 9, 2026, used the tokenizer (the scheme that splits text into tokens) first introduced with Claude Opus 4.7. Identical text yielded roughly 30% more tokens than on models before Claude Opus 4.7. Treat that figure as approximate, because the real increase depended on content and workload shape. Engineering could get measured numbers by sending our prompts to the token counting API with `model: "claude-fable-5"`. Both models offered a 1M token context window by default and a 128k ceiling on output tokens.

**Empty refusals stopped costing money.** Starting June 2, 2026, a Claude API request that returned `stop_reason: "refusal"` was not billed if Claude had generated no output. The Claude Fable 5 launch repeated this for that model. The condition matters: the rule covered refusals that came before any output.

**Advisor output became cappable.** Also on June 2, the advisor tool, whose responses come from an advisor model, gained a `max_tokens` parameter. Setting `tools[].max_tokens` on its tool definition capped the advisor's output per call, cutting output token cost and latency where full-length advice was unnecessary.

**Search and fetch responses could be slimmer.** On June 11, `web_search_20260318` and `web_fetch_20260318` added `response_inclusion`, which dropped already consumed result blocks from the API response in agentic workflows. No beta header was needed. It was announced as a change to response contents, so we have not booked a saving against it.